`issuer`, `token_endpoint` and `registration_endpoint` all use the tunnel host when backend OAuth calls run through an MCP tunnel on Claude Platform (research preview). In the authorization server's `/.well-known/oauth-authorization-server` response, `authorization_endpoint` alone names your allowlisted host:

```json
{
  "issuer": "https://auth.<tunnel-domain>",
  "authorization_endpoint": "https://<your-allowlisted-host>/authorize",
  "token_endpoint": "https://auth.<tunnel-domain>/token",
  "registration_endpoint": "https://auth.<tunnel-domain>/register",
  "code_challenge_methods_supported": ["S256"]
}
```